**Why a short or empty page of Plugins is not the end**

A response with fewer Plugins than the requested `limit`, or with an empty `data` array, can still be followed by more results:

```json
{
  "data": [],
  "next_page": "page_MjAyNi0wOS0xNlQxNDowNTowOVo"
}
```

Stopping here could miss Plugins. The client sends the token back as the `page` query parameter, which allows up to 2048 characters, and repeats until the token comes back null. That token is `next_page` from the Claude API's List Plugins endpoint, `GET /v1/organizations/plugins`, which is restricted to Claude Enterprise organizations and unavailable where HIPAA readiness is enabled.